Some LLM gateways pass Claude Code's requests on to an upstream that refuses fields meant for Anthropic-format endpoints. The symptom is a `400` response mentioning `Extra inputs are not permitted`, `context_management` or another field the upstream doesn't recognize. Most pre-release fields disappear from requests once `CLAUDE_CODE_DISABLE_EXPERIMENTAL_BETAS=1` is set. Certain betas fall outside that flag's control, and those call for the `CLAUDE_CODE_USE_*` variable of the matching provider, which limits Claude Code's requests to what that provider accepts.